`CLAUDE.md` and the Markdown files matching `.claude/rules/*.md` are repository context files that Claude Tag reads. They load when Claude clones a repository that an admin has granted it, for example by adding the repository to a bundle under **Claude's access**. The format is the same one Claude Code uses for these files. This loading doesn't extend to a repository's `.mcp.json`, which Claude Tag does not load.